With a work or school account, Claude's Microsoft 365 connector searches and analyzes documents across SharePoint sites and OneDrive libraries. Changing files is a separate matter that depends on write actions, the capability that lets Claude modify content and not merely read it. Only when write actions are on for the organization can Claude create, update, copy, move, rename, and delete files in OneDrive and SharePoint.